A research librarian paid for an individual Claude subscription and often ran out of usage by mid-afternoon. When her library consortium considered a group plan, she asked whether she would get more room or less. Anthropic's January 28, 2026 update on the Claude Team plan answered this: every Team seat includes more usage than the Pro plan, the individual subscription she had. Team seats come in two types. A standard seat already exceeds Pro, and a premium seat includes five times the usage of a standard seat. A standard seat would therefore give her more than she had, and a premium seat would give her five times that again. If even a premium seat fell short, the plan's admins could purchase additional capacity for the team.